**Q: I pointed my MCP server's icon `src` at an https link on our CDN, expecting Claude to download it for my MCP App. It never shows. What did I get wrong?**

The link is the problem: Claude doesn't fetch a declared icon from a URL. For Claude to use your icon on an MCP App (an interactive interface inside a conversation), `src` has to contain the image itself as an inline `data:` URI, in PNG or JPEG form.

You don't have to delete the CDN entry if other clients rely on it. An `https:` entry may remain in the `icons` list, as long as it comes after the inline one. Even with a correct icon, declared icons aren't offered in every organization or conversation.